**Asking for old and new permissions together fails**

To cover every case during a migration, the developer of a game-dialogue generator requests the old and new billing permissions at once. The request fails with `invalid_scope`. It asked for these scopes:

```text
org:billing_attribution billing:attribution offline_access
```

The game tool uses Linked billing, a beta Claude Platform feature that lets customers pay for Claude usage through their own Claude organization. A scope is a permission that the customer approves. `org:billing_attribution` is deprecated and has to be sent alone. A pushed authorization request that pairs it with either `billing:attribution` or `offline_access` gets `invalid_scope`.

To give customers their own tokens, the developer drops the deprecated scope from the request and asks for:

```text
billing:attribution offline_access
```

The app needs both turned on under its **Permissions** tab, and it needs a default workspace. A request that still uses `org:billing_attribution` lists nothing else.